Daniel, a technical writer, scripts Claude Code to reorganize a docs folder: create directories, move pages, rewrite links. File changes go through fine, but he wonders why the run won't execute his site's build command at the end.

He is using `--permission-mode acceptEdits` with `claude -p`, and the behavior is expected. In this mode Claude writes files without a permission prompt, and Claude Code auto-approves common filesystem commands such as `mkdir`, `touch`, `mv` and `cp`. Apart from the read-only command set, other shell commands and network requests still need an `--allowedTools` entry or a `permissions.allow` rule. Daniel can add Bash to the allowed tools:

```bash
claude -p "Reorganize the docs folder, then run the build" \
  --permission-mode acceptEdits --allowedTools "Bash"
```

Some actions are auto-approved by no permission mode, and that limit still applies under `acceptEdits`.